**People using our support bot complain about staring at a spinner before Claude's reply shows up. Where do I start?**

Work through three levers. First, choose a suitable model and effort level. Claude Haiku 5.5 (`claude-haiku-5-5`) is rated fastest in the current lineup, and its `effort` parameter, `medium` by default on the Claude API, steers how deeply it thinks. Second, shape your prompts. Third, stream the output.

These levers line up with what drives response time: actual latency depends on prompt length, output length, and thinking effort, so the model's comparative rating is only part of the picture. Anthropic's guide on reducing latency covers model and effort choice, prompt shaping and streaming: https://platform.claude.com/docs/en/test-and-evaluate/strengthen-guardrails/reduce-latency